Before adding any new tool to his laptop, a graduate student in ecology likes to know where its parts will run. He is considering a plugin that would give Claude memory lasting from one session to the next, and he asks whether any of it lives on his machine.

For the Kemory Plugin, the answer is on its Claude marketplace page under "What's included". The first item is a component named Kemory, and the page labels it "Runs on your computer". So that part of the Kemory Plugin runs on his own laptop. The same list also names the plugin's other contents: two skills, two commands and six hooks, which together with the Kemory component make up what he gets when he adds the plugin to Claude.